**Half price for Claude work that can wait a day**

Some workloads have no one waiting on the response, and their results are still useful if they arrive as much as 24 hours later. Claude Platform discounts that kind of work by 50% through batch processing. What the developer gives up is speed rather than quality: outputs are not worse, they only take longer to come back. That places batching alongside prompt caching and token hygiene among the levers that save money without touching quality.